Single sign-on adds three hosts to what a developer's browser must reach: `sso.claude.com`, `auth.workos.com`, and `api.workos.com`. With or without it, the browser needs `claude.ai`, `claude.com`, `platform.claude.com`, `assets-proxy.anthropic.com`, `captcha.claudeusercontent.com`, `challenges.cloudflare.com`, `hcaptcha.com`, and `*.hcaptcha.com`. The terminal has a shorter list, made up of `platform.claude.com`, `api.anthropic.com`, and any OpenTelemetry collector that the administrator configured. A Claude Desktop third-party (3P) organization should confirm all of this access before it manages Claude Code in the terminal and VS Code from the Enterprise Admin Console.